Balancing false positives against false negatives when judging content appropriateness can be done by running multiple prompts and setting different vote thresholds, according to Anthropic's "Building Effective AI Agents" guide. The same guide says code can be checked for vulnerabilities by applying several different prompts to it. Both are given as cases suited to the voting pattern, a form of parallelization in which prompts run in parallel.